**Auto mode and bypass permissions mode compared in Claude Code 2.1.326**

Auto mode and bypass permissions mode are two of Claude Code's permission modes. Release 2.1.326 changed each of them, in different ways.

| Area | Auto mode | Bypass permissions mode |
|---|---|---|
| Main change | It ignores some wildcard shell allow rules. | Some tool calls ask for approval. |
| Result | The safety check decides those commands. | Those calls are denied where no one can be asked. |
| Windows or PowerShell | It judges wildcard allow rules whose program is a Windows backslash path. | The PowerShell tool asks about some more commands even in this mode. |

In auto mode, the ignored wildcard rules include ones that name no program and ones that begin with `$HOME`. Calls under backslash-path wildcard rules can be blocked, while exact rules keep their allow. The changelog said Anthropic planned to restore rules that start with `.\`. A related change affects managed configuration: an `autoMode.environment` list without `"$defaults"` replaces all built-in entries in Claude Desktop and Agent SDK apps too, and the remedy is to add `"$defaults"` or copy the sensitive-target entries.

The PowerShell tool refuses some commands outright. It also rejects some that define a function named like a built-in command, which gives Claude the chance to rename it.

The release added a separate check on folders. In local terminal sessions, `--add-dir` and `/add-dir` show the trust prompt for a folder that has not been trusted yet, and `claude --bg` refuses such a folder.